A podcast-production tool has a saved lead agent with two helpers listed, one for show notes and one for fact-checking. The developer began writing a loop to launch each helper separately and pass results between them.

Claude Managed Agents (beta, header `managed-agents-2026-04-01`) doesn't need that loop. Multiagent work starts from one session that references the lead agent. In the Python SDK, with the lead agent and environment already created:

```python
session = client.beta.sessions.create(
    agent=lead_agent.id,
    environment_id=environment.id,
)
```

The lead then delegates as needed to the saved agents in its `subagents.predefined_agents` list, each working in its own context-isolated thread. It can also delegate to inline agents, which are unsaved agents it defines while handing out work, unless those are turned off.